An `admin` service account can end up with a Workload Identity Federation token that reaches nothing beyond the Claude API in its rule's workspace. This happens under a `workspace:developer` rule, where the token is capped below the account's role. A minted token receives only what both the role and the rule allow, and the upper limit on the rule's side is its `oauth_scope`.